A trademark prosecutor reviewing a triage memo needs to know where each hit came from and how wide the search went. The `/ip-legal:clearance` skill in the ip-legal plugin of Anthropic's claude-for-legal repository chooses its searches from `## Available integrations` in the practice profile, `~/.claude/plugins/config/claude-for-legal/ip-legal/CLAUDE.md`. With a trademark search connector (Solve Intelligence, Descrybe, or any MCP exposing TM-registry search), Claude runs a preliminary search across the relevant classes and jurisdictions. It notes the search date and scope: which registries, which classes, exact-match versus fuzzy, and design search or not. With a legal research connector (CourtListener, for case law and TTAB decisions), Claude sweeps for reported disputes involving the mark or a close variant. In both cases every result is attributed to its source, so the prosecutor can trace each one.